**One agent, tools in AWS today and on a local machine tomorrow**

The place where tools execute is a per-session choice in the Amazon Bedrock beta of Claude Managed Agents. A developer can start one session whose tools run on their own machine by supplying the self-hosted environment ARN of their Amazon Bedrock project. The next session can run its tools inside the AWS account when it is given the ARN of an AgentCore Runtime or of one of its endpoints. Either Amazon Resource Name goes into the same session creation field, `environment_id`.